**Q: We're on AWS and hand long MCP jobs to a subagent. I send the session a message every few hours to keep it fresh. That covers the subagent too, right?**

It doesn't. On Claude Platform on AWS, a Claude Managed Agents (beta) session requires reauthentication 6 hours after the last user event. If an MCP Task (a long-running MCP call in a session with async tools) hasn't ended by then, the session goes idle with an error and the script doesn't get the result.

Sending a `user.message` before the 6 hours pass is the right defense, but that message doesn't reauthenticate a subagent's thread. Move the long MCP Tasks to the primary thread and keep sending the messages in time.